A developer who asks which protocol handles a login with a Claude account will find a standard one: the authorization code flow of OpenID Connect (OIDC), used with Proof Key for Code Exchange (PKCE). The role of OpenID provider belongs to Anthropic. Each sign-in through Sign in with Claude, which is in beta, runs this way, using Claude Platform OAuth.